Three lines in a proxy log puzzled Rashid, who was reviewing a colleague's Go service. They showed one URL for a stored agent note with three different HTTP verbs, and he wanted to know which client call produced each line.

They come from `client.Beta.MemoryStores.Memories`, the beta service in the Anthropic Go SDK for memories inside a memory store. On `/v1/memory_stores/{memory_store_id}/memories/{memory_id}`, `Get` sends GET, `Update` sends POST and `Delete` sends DELETE.

```go
// updateParams is an anthropic.BetaMemoryStoreMemoryUpdateParams
mem, err := client.Beta.MemoryStores.Memories.Update(ctx, memoryID, updateParams)

// deleteParams is an anthropic.BetaMemoryStoreMemoryDeleteParams
gone, err := client.Beta.MemoryStores.Memories.Delete(ctx, memoryID, deleteParams)
```

`New`, `Get` and `Update` each return `*anthropic.BetaManagedAgentsMemory`, the type of `mem` above. `Delete` has its own result, so `gone` is an `*anthropic.BetaManagedAgentsDeletedMemory`. A POST to that URL in Rashid's log is therefore an update of an existing memory.